**Does the Claude Desktop `.msix` replace an old `.exe` install?**

*Some of our Windows users had Claude Desktop before our rollout. I figured provisioning the new package would upgrade those copies.*

That doesn't happen. When you provision the `.msix` package for Claude Desktop on third-party (3P), the standard app with a managed third-party inference configuration, an existing legacy `.exe` install stays where it is. A user who opens that legacy copy gets only tasks without the virtual machine that Claude Desktop normally runs on the device, and such tasks are limited. Remove the legacy install separately. The removal is done as each affected user, not from the system account or an elevated session.